**Q: I heard that every tool in the OnePay integration for Claude is named "get" something, and that there are about twenty. True?**

That's right, and the count is exactly 20. The OnePay listing in the Claude marketplace names 20 tools, and each name begins with the prefix `get_`. Two examples are `get_user_accounts` and `get_account_features`. The pattern holds from the first tool in the alphabetical list, `get_account_features`, to the last, `get_user_accounts`. The names in between refer to areas such as transactions, account summaries, credit scores, rewards and savings goals.